**Account changes that return a purchased Claude balance**

Some changes to a personal Claude account bring money back. Moving the account into an organization (Bring what you can is one way), closing it through Start fresh, having it close at a domain claim deadline, and upgrading to Team in place each lead to a refund. The refund covers usage credits, which Pro, Max, and Ultra subscribers purchase to work beyond their included limits. Only unused credits purchased directly from Anthropic are returned this way.